"The Founder's Playbook: Building an AI-Native Startup," published by Anthropic, introduces market research and competitive mapping in its Idea stage chapter but notes that the work "isn't a one-time exercise." Founders keep making discoveries and changing their thinking through the later MVP (minimum viable product) and Launch stages. The guide therefore says it is important to repeat these exercises whenever the startup's hypothesis evolves.